**What happens when a weather request fails in the TypeScript MCP quickstart?**

*Q: Do I need a try/catch around the weather fetch helper in the TypeScript MCP quickstart? And can it hang forever?*

The helper in the Model Context Protocol (MCP) weather server handles both itself:

```typescript
async function makeNWSRequest<T>(url: string): Promise<T | null> {
  const headers = {
    "User-Agent": USER_AGENT, // "weather-app/1.0"
    Accept: "application/geo+json",
  };

  try {
    const response = await fetch(url, {
      headers,
      signal: AbortSignal.timeout(30_000),
    });
    if (!response.ok) {
      throw new Error(`HTTP error! status: ${response.status}`);
    }
    return (await response.json()) as T;
  } catch (error) {
    console.error("Error making NWS request:", error);
    return null;
  }
}
```

`AbortSignal.timeout(30_000)` puts a time limit on the National Weather Service request. A response that isn't `ok` throws, and the `catch` block logs the failure and returns `null`, so check for `null` in the caller. Success returns the parsed JSON as `T`. The log uses `console.error`, which writes to stderr and is safe for STDIO servers.